**Finding out whether a caller can move files**

An accounting startup's remote MCP server works as a Claude connector and serves several MCP revisions. Tomás, its backend developer, needs each tool call to tell him whether the caller can send or fetch files.

The experimental File Uploads and Downloads extension, which can have breaking changes, puts that declaration in the call's metadata. With the low-level `Server` in the Python SDK (`mcp` 2.3.0), it's at `ctx.meta["io.modelcontextprotocol/clientCapabilities"]["extensions"]["io.modelcontextprotocol/files"]`. Tomás reads it only when the call uses revision 2026-07-28 or later:

```python
FILES = "io.modelcontextprotocol/files"

meta = (ctx.protocol_version >= "2026-07-28" and ctx.meta) or {}
caps = meta.get("io.modelcontextprotocol/clientCapabilities") or {}
settings = (caps.get("extensions") or {}).get(FILES) or {}
declared = {} if "revision" in settings else settings
```

Two cases leave `declared` empty, which means neither uploads nor downloads. One is a call of an older revision. The other is settings that contain a `"revision"` key, since this server knows no such revision.